A junior buyer preparing her first request to suppliers asks what has to go in it. The supplier-quote-request skill in Claude for Manufacturing builds a supplier RFQ (request for quote) package with a cover request, the technical package at the verified revision, quantities and the demand picture, the buyer's own delivery requirements (first article date and production schedule), quality clauses, commercial terms, and the response schedule with the mandated bid format.

The package is a controlled document, so it uses the plant's own template, never the house style. It is emitted in the reply between delimiters, even when it is also saved to a file, and everything internal stays outside them:

```
=== SUPPLIER RFQ PACKAGE — SENDABLE ===
…what the supplier receives, and nothing else…
=== END ===
```